**The commit-push-pr command in anthropics/claude-code just allows any git command, right?**

No, it names particular commands. The frontmatter (the metadata block at the top) of `.claude/commands/commit-push-pr.md` has an `allowed-tools` field with six Bash command patterns:

```
allowed-tools: Bash(git checkout --branch:*), Bash(git add:*), Bash(git status:*), Bash(git push:*), Bash(git commit:*), Bash(gh pr create:*)
```

Five of these patterns are git commands: `git checkout --branch`, `git add`, `git status`, `git push` and `git commit`. The sixth, `Bash(gh pr create:*)`, covers the command used to open the pull request. No general git pattern appears in the list, and each of the six entries spells out its own command followed by `:*`.